**Preparing the environment before automating WIF setup**

Before scripting service accounts or workload identity federation (WIF) for an Anthropic organization, check which credential the Python SDK will send. These Claude Admin API endpoints accept only an `org:admin` OAuth token and reject every API key. Put the token in `ANTHROPIC_AUTH_TOKEN` and leave `ANTHROPIC_API_KEY` unset, since the key takes precedence if both are present. With that in place, and an SDK release from August 26, 2026 or later, an account with a name and an organization role is made by `service_accounts.create()`:

```python
client.beta.organization.service_accounts.create(name="inference-worker", organization_role="developer")
```